Plain Amazon Bedrock lists two Sonnet versions for summarizing old turns while resending new ones unchanged: Claude Sonnet 5.5 and Sonnet 5. Microsoft Foundry (hosted on Azure) adds Sonnet 5.6 to that pair but leaves out Sonnet 4.6. The full set of Sonnet 5.6, 5.5, 5 and 4.6 is found on the remaining platforms, namely Foundry hosted on Anthropic, Google Cloud (Google managed), Claude Platform on AWS, Amazon Bedrock (bedrock-runtime) and the Claude API. That is the Sonnet picture for keep-tail compaction, in beta on the Messages API.